**What is claude-tag-troubleshoot? I saw the name in an Anthropic repo and can't tell what it's for.**

claude-tag-troubleshoot is a Claude Code plugin that helps you set up and debug @Claude, the agent that answers when someone tags `@Claude` in a connected chat surface. It lives in Anthropic's GitHub repository anthropics/claude-tag-plugins, alongside plugins such as asana, bigquery and datadog that connect the agent to individual SaaS services. Unlike those, this one is aimed at @Claude's own setup. The repository's plugin table describes it as "Configure and debug @Claude agents — agent scopes, profiles, connections, plugin/skill loading."